**Decision guide: what a change costs in a four-breakpoint Claude prompt cache**

Consider a Claude Messages API request with four explicit `cache_control` breakpoints, each closing a cached segment. In order, the segments are the tool definitions, the static system instructions, the retrieved knowledge base documents (RAG context), and the conversation history. One rule predicts the outcome of any edit: the segment that changes becomes invalid along with every segment after it, and the segments before it stay usable.

| Change to the request | Segments reused |
|---|---|
| A new turn is appended and earlier content is untouched | All four |
| The conversation changes, with the same tools, instructions and documents | The first three |
| The RAG documents are updated, with the same tools and instructions | The first two |

**Should documents share a system block with the instructions?** Give them a separate text block with its own breakpoint, positioned after the instructions. Instructions rarely change between requests, and the split means a document refresh leaves the tools cache and the instructions cache intact.

**Should a live conversation be edited or extended?** Appending preserves the most cache. On Claude models with preserved thinking there is a second reason: a request that alters earlier content and also sends thinking blocks back can fail with a 400 error. On those models, deliver mid-conversation changes in a new message.

**What confirms the best case?** When a later request only adds a user message and moves the fourth breakpoint onto it, `cache_read_input_tokens` reports everything cached so far, meaning tools, instructions, documents and the previous conversation. `cache_creation_input_tokens` reports just the new user message plus the assistant turn before it.